**Q: When I ask Claude Cowork to find existing filter patterns in our product, isn't it cleaner to just say "filters"? Listing examples seems like it would box the search in.**

It works the other way: naming the variants widens Claude's search. In a pattern consistency audit, Claude looks for every surface that already solves your design problem, and the same design intent often shows up under different names. For an inline filter, that intent may appear as chips, segmented controls, dropdowns or facets. Spell them out in the prompt, for example "find every surface in our product using something similar (chips, segmented controls, dropdown filters, faceted sidebars)."